**How much detail does an "above your cost limit" row need? The person reading our Claude API latency report will want to know how far over it was.**

Show the lever's price. In the options table of a measured latency search, where many changes are weighed on an eval, a lever marked "not tried" for being above the cost limit per task carries its price next to the reason.

A second piece depends on where the limit came from. If the user named the limit, the reason and the price are enough. If the user never named one and the default applied, the entry also says that no extra cost was agreed. An approved budget for measuring does not count as a named limit, because it is a separate decision from the cost limit per task.